One codebase powers a grant-writing assistant that is sold through several clouds, and it rewrites earlier turns that carry the model's thinking. The maintainer expected to keep a lookup table of beta names per cloud. For thinking block-binding controls, the pair `thinking.block_binding` and `input_transformations`, one name serves the Claude API, Claude Platform on AWS, Amazon Bedrock and Vertex AI: `thinking-binding-controls-2026-08-01`.

Only the placement varies. Claude in Amazon Bedrock and Vertex AI both read it from the `anthropic-beta` HTTP header:

```
anthropic-beta: thinking-binding-controls-2026-08-01
```

Bedrock InvokeModel takes it in the `anthropic_beta` body field instead.

The controls are in beta on those four platforms. Support on Microsoft Foundry is unconfirmed, meaning not verified either way, so the Foundry build can't assume it. Wherever the header is rejected, use strip-and-retry.